**Q: What's the highest `max_tokens` a Claude batch request accepts, and what unlocks it?**

By default, a request in the Message Batches API is capped at 128,000 output tokens. Sending the beta header `output-300k-2026-03-24` turns on extended output, a beta feature that raises the `max_tokens` cap to 300,000.

The header helps only on models that have a batches ceiling in the output limits table, such as Claude Opus 5.5 (`claude-opus-5-5`). Claude Opus 5.6 and Claude Sonnet 5.6 are exceptions: on those two models, asking for more than 128,000 output tokens fails whether or not the header is present. That failure can be slow to appear, because you might not see the error until the batch ends.